**Compliance API is on for our org and my request looks well-formed, yet the Access Transparency log answers 400. How?**

On the transparency log endpoints (beta), `400` isn't limited to badly formed requests. One case fits your description: the Compliance API is enabled for your organization but not for its parent, and your key covers the whole parent organization.

If that isn't your setup, the other triggers are these:

- `anthropic-version` is empty or isn't an available version.
- `organization_id` is malformed, or a parent-organization key left it out.
- A query parameter is unknown, or one of the endpoint's own parameters is invalid.
- The Compliance API is not enabled.